**Timeline: a responder joins and later leaves a PagerDuty team**

This sequence traces one person through the PagerDuty REST API calls described in the `pagerduty-api` skill of Anthropic's claude-tag-plugins repository.

**Arrival.** The team lead finds the new colleague with `GET /users`, searching by name or email through `query`. The call also filters by `team_ids[]`, and `include[]` can bring in `contact_methods`, `notification_rules`, `teams` or `subdomains`.

**Joining the team.** `PUT /teams/{id}/users/{uid}` adds the person, with a body that sets one of three roles: `manager`, `responder` or `observer`. `GET /teams/{id}/members` then shows the member and the role. The team's escalation policies are associated or dissociated separately, at `PUT/DELETE /teams/{id}/escalation_policies/{eid}`.

**Becoming reachable.** Phone, SMS, email and push details are added through `POST /users/{id}/contact_methods`. Ordered notification rules follow at `POST /users/{id}/notification_rules`, each saying that after N minutes PagerDuty should notify through contact method X at urgency Y. The skill's reference treats these rules as the ground truth for "why didn't I get paged." With a user token, the responder can fetch their own record at `GET /users/me`, an endpoint that works only with user-token auth.

**Entering a rotation.** A new schedule is drafted with `type`, `name`, `time_zone` and `schedule_layers`. Each layer lists its `users` as `user_reference` objects beside `start`, `rotation_virtual_start` and `rotation_turn_length_seconds`, for example 604800. `POST /schedules/preview` renders the rotation as a dry run, and `POST /schedules` creates it.

**Departure.** `DELETE /teams/{id}/users/{uid}` removes the person from the team. An admin can view or delete the user's active browser and app sessions at `GET/DELETE /users/{id}/sessions`.